**Methods added by SEP-2663**

SEP-2663, the Model Context Protocol proposal for the Tasks extension (created 2026-04-27), introduces three methods:

```
tasks/get
tasks/update
tasks/cancel
```

They operate on tasks, the asynchronous handles that an MCP server may return for a `tools/call` request in place of a final result. The polling lifecycle is consolidated into `tasks/get` and `tasks/update`. This list reflects the design as accepted at Final status; the current MCP specification is authoritative for later changes.